A hospital's employment counsel is preparing a separation agreement for a 52-year-old billing manager and asks whether age changes anything about the waiver. It does. As the termination-review skill in Anthropic's employment-legal plugin (claude-for-legal repository) explains, when an employee is 40 or over, a federal law known as OWBPA imposes specific requirements on the release. They affect the consideration period, the revocation period, and the required advisements. For group terminations, OWBPA also requires decisional-unit disclosures. This is why the skill's first step collects the employee's age and asks whether other employees are being terminated as part of the same decisional unit or program. The skill tells Claude to research the currently operative rule for the billing manager's specific situation and to cite primary sources.